Claude 3 Sonnet served as the default model for the free plan of Cody, Sourcegraph's AI coding assistant, according to Anthropic's Sourcegraph case study. The case study credited Claude 3 Sonnet with improved coding abilities. It also reported that the model delivered chat and command responses at twice the speed of Anthropic's previous model, Claude 2.1.